As a top-level agent field, `multiagent` is where Claude Managed Agents (beta) takes the roster, meaning the subagents that a coordinator agent may delegate to within a session. It belongs to the agent's own configuration. Two other locations are often tried and both are wrong: the parameters of `sessions.create()`, and the agent's `tools[]` list. No tool entries for delegation need to be written, because a coordinator receives delegation tools automatically and chooses when to use them.